**Remote Control disconnected: `Signed out of Claude`**

```text
Remote Control disconnected — Signed out of Claude — run /login, then /remote-control
```

`Signed out of Claude` tells you that you signed out on this machine, for example by running `/logout` in another terminal. Claude Code renews the Remote Control connection with your saved claude.ai login, and after a sign-out it has no saved login left to use. The local Claude Code session continues. As the message says, run `/login` and then `/remote-control` to reconnect.